# Why a Dependency Map Can Be Incomplete: Checks 4 and 6 of modernize-preflight

The code-modernization plugin for Claude Code opens a modernization project with its `modernize-preflight` command, which inspects the legacy code at `legacy/$system` (`$system` being the name given to the system). A dependency map is only as good as what is in the source tree, and two of the command's checks look for what the tree lacks.

**Check 4, Source completeness,** searches for the stack's equivalents of four kinds of gap:

1. *Referenced-but-missing includes.* These are copybooks, headers or imports that resolve nowhere. The command counts them and lists the top names.
2. *Deployment and config descriptors.* Examples are JCL, CICS CSD, `web.xml` or route configs, and cron and scheduler definitions.
3. *Data definitions.* This covers DDL, schemas, record layouts and ORM mappings.
4. *Binary-only artifacts.* Load modules, jars and DLLs that come with no source are flagged at this stage.

The second category carries a specific consequence. According to the command, when the descriptors are absent, finding the system's entry points and joining code to storage both become guesswork.

A different kind of gap appears when the code is one directory inside a larger repository. **Check 6, Scope boundary,** then lists the *outbound* dependencies: things inside `legacy/$system` that rely on source outside it, such as project or module references, shared includes, or a parent build file. The plugin's map and its delta catalog see only what sits under `legacy/$system`, so each outbound dependency is one they would silently miss.